Amara, an engineer at a news-verification startup, knows that her agent's mid-run summaries lose important details, but she does not know what a good summarizing prompt should demand. She wants a working model to copy.

The Claude Cookbook's agentic search harness offers one for server-side compaction, the Claude Messages API beta (`compact-2026-01-12`) that summarizes a long conversation. The summary must open with the original question, verbatim and in full, in `<original_question>` tags. It then covers key sources found, data extracted, partial answers and remaining work, calls no tools, and repeats the answer-format instruction word for word.

```python
COMPACT_INSTRUCTIONS = (
    "Your summary MUST begin by restating the user's ORIGINAL QUESTION "
    "verbatim and in full, wrapped in <original_question> and "
    "</original_question> tags. Then summarize the research progress so "
    "far: key sources found, data extracted, partial answers, and what "
    "remains to be done. Do NOT call any tools. Your summary MUST also "
    "include this instruction verbatim: 'Provide your final answer "
    "wrapped in <result> and </result> tags.'"
)
```

Amara passes this Python string as `instructions` on the `compact_20260112` edit inside `context_management`.